Not every deployment of anthropics/commerce-agents has to configure anything for sessions that run long. The field `clear_tool_results_above_tokens`, which has the API server clear the oldest tool results, serves the Messages API runtimes on the Claude 5.5 models. According to the repository's deployment guide, it is unnecessary on the two paths that do their own compaction of long sessions, namely the Claude Agent SDK and Managed Agents.